**`resized_size` on oversized input: swap, search, round**

`resized_size`, a Python helper that predicts Claude's pre-padding image size in the Claude API, treats a too-large portrait image by calling itself with width and height swapped. Any other too-large image gets a binary search over the width, with the height derived from the aspect ratio and kept at 1 or more. Ports to other languages must send exact halves to the even neighbor, as Python's `round()` and the API do.

```python
import math

def resized_size(width, height, max_edge, max_tokens):
    def fits(w, h):
        return (math.ceil(w / 28) * 28 <= max_edge and math.ceil(h / 28) * 28 <= max_edge
                and math.ceil(w / 28) * math.ceil(h / 28) <= max_tokens)
    if fits(width, height):
        return width, height
    if height > width:
        h, w = resized_size(height, width, max_edge, max_tokens)
        return w, h
    aspect = width / height
    lo, hi = 1, width  # lo always fits; hi never fits
    while lo + 1 < hi:
        mid = (lo + hi) // 2
        if fits(mid, max(round(mid / aspect), 1)):
            lo = mid
        else:
            hi = mid
    return lo, max(round(lo / aspect), 1)
```